A gardening-advice service plans an assistant that is defined once, runs a conversation per customer, and remembers each customer's soil type between visits. The developer maintains a Python backend and a TypeScript admin tool, and examples he has read disagree on which client properties to call.

On Amazon Bedrock, where Claude Managed Agents is in beta, the SDK supports exactly three resources, and they map onto his plan:

- Agents, for the assistant's definition: `client.beta.agents`
- Sessions, for each run: `client.beta.sessions`
- Memory stores, for what is remembered: `client.beta.memory_stores` in Python and `client.beta.memoryStores` in TypeScript

The agent and session names are the same in both languages. Where a general Claude Managed Agents guide shows a different name, the Amazon Bedrock names above are the ones to use.